# Three cents a chart: what a Chartography price includes

Claude Opus 5.5 at `low` effort scored 68.7 on Chartography for about $0.03 USD a chart in Anthropic's measurements. At the same effort, Claude Fable 5.1 scored 62.5 for $0.15 USD and Claude Opus 5 scored 49 for $0.16 USD. Anyone who reuses these figures needs the conditions behind them.

**The setting.** Chartography is a 100-question chart-reading benchmark from Surge AI. Anthropic ran it on Claude Managed Agents with tools, using Claude Sonnet 4.6 as the grader. As a result, the scores are meaningful only relative to Anthropic's other configurations, and they cannot be set against the published leaderboard or the Claude Opus 5.5 system card. Spreads between repeat runs were as large as 10 points.

**The cache assumption.** The prices describe routine use. On Managed Agents, the first request of a session reads the agent's shared system prompt and tools from the cache if another session of that agent ran in the previous 5 minutes. A chart run on its own does not get that cache read. It cost about $0.03 USD more with Opus 5 or Opus 5.5 and about $0.12 USD more with Fable 5.1. For Opus 5.5 at `low`, the extra is about as large as the routine price, so an isolated chart comes to roughly $0.06 USD.

**The omission.** Sandbox time is left out of the costs. In the August 2026 runs it added less than 1%.

**The higher-effort reference.** The `low` results are not Fable 5.1's best. At `high`, its default, it scored 82, 79 and 79 on October 7, 2026, a mean of 80.0.